**Q: We log hook events from our TypeScript agent and we also collect OpenTelemetry data. Right now I line the two up by timestamp, which is painful. Is there a shared identifier?**

There is one: `prompt_id`. Version 0.3.196 of the Claude Agent SDK for TypeScript added a `prompt_id` field to hook input payloads, the data that a hook receives when its event fires. Its purpose is correlating hook events with OpenTelemetry prompt-level events.

Record `prompt_id` from each hook input in your hook logs, then use it to join those log lines to the prompt-level events in your OpenTelemetry data. That replaces the timestamp matching. The field arrived in 0.3.196, so upgrade to that version or later before you depend on it.